A sentinel stop sequence lets a Claude API response end early based on its content. The developer picks a marker, for example `<CANNOT_REVIEW>`, has the prompt tell the model to emit it when it cannot proceed, and registers the same string as a stop sequence on the request. Generation ends as soon as the marker appears. The output tokens that would have gone into explaining the problem are never generated.